Transport-adjacent protocol architecture, in the charter of the Model Context Protocol (MCP) Transports Working Group, means the protocol-wide message-flow concerns that scalable, interoperable transport bindings require. The named examples are request association, per-request metadata, stateless operation, and migration from legacy initialization and transport-session models. The area is in scope, so the group's work reaches past any single binding to message flow across the protocol.